A single memory in a Claude API memory store can hold up to 102,400 bytes, or 100 kB, of UTF-8 text. A memory is a text document stored at a path, and this ceiling covers the text of that document. The field that the cap governs is `content`, which an application sends in the body of the beta request `POST /v1/memory_stores/{memory_store_id}/memories`.